"I saved it twice and the sales floor still gets the old wording," writes the training lead at a garden-center chain. Last month a developer's script switched the product-advice plugin to a chosen build, and it succeeded.

That script explains the symptom. In the Plugins API for Claude Enterprise, each successful `POST /v1/organizations/plugins/{plugin_id}` (Python `client.organization.plugins.update(...)`) sets the plugin's pin through the API. A pin holds the plugin on one served version, the version that members receive. From that point, a save in claude.ai does not move the served version.

Two events end this behavior: someone chooses a version in claude.ai, or a publish into the plugin goes through. The training lead can therefore choose the version she wants in claude.ai. The plugin remains pinned after either event, since unpinning is possible neither in claude.ai nor through the API.